**The reply mode of one Slack channel, week by week**

This timeline follows `#vendor-questions`, a regular channel that isn't shared, through the Claude Tag API (in beta, Claude Enterprise organizations only). Reply mode, the `reply_mode` field in JSON (`replyMode` in the Java and PHP SDKs, `ReplyMode` in C# and Go), decides how Claude takes part in a channel.

**Week 1.** Before anyone sets the channel up, a member chooses **Only when @-mentioned** in Slack. The choice isn't stored.

**Week 2.** An admin prepares a Set Up Slack Channel request and considers including `{"type": "thread"}`. She leaves it out: Claude hasn't been used in this channel, and `thread` is never available in such a channel, not even from the request that sets it up.

**Week 2, after setup.** A read shows `"reply_mode": null`, and with `include_inherited=true` the source is `{"type": "default"}`. The admin assumes `automatic` is in effect, but the member's unstored choice still applies. Claude would use `automatic` only if nobody had chosen a mode in Slack and nobody had attached the channel to an on-call setup before Claude's first use. Such an attachment can start a channel at `always_awake`, and the person who attached it can pick another mode.

**Week 3.** A new read returns `{"type": "mention_only"}` where `null` used to be, though the admin wrote nothing. A mode chosen earlier in Slack can surface on a later read in this way.

**Week 4.** Claude has now been used in the channel, so that obstacle to `thread` is gone. The write can still return `400` if the mode isn't available to the organization.